`safeguards_storage` and `transcripts_storage` are the Admin API fields to set when creating a Claude Platform workspace with Enterprise Frontier Safeguards (EFS). Set both to your bucket, and add `external_key_id` if you use a customer-managed key. Some SDK languages spell the names differently:

```text
Admin API: safeguards_storage, transcripts_storage, external_key_id
Java:      safeguardsStorage, transcriptsStorage, externalKeyId
PHP:       safeguardsStorage, transcriptsStorage, externalKeyID
C#, Go:    SafeguardsStorage, TranscriptsStorage, ExternalKeyID
```